Two screens are planned for a shipping line's admin console: an overview of all roles defined in a Claude Enterprise organization, and a detail panel that opens when someone clicks one.

The Compliance API has a role-record endpoint for each. List Compliance Roles feeds the overview by paging through the roles defined on one organization:

```bash
curl --fail-with-body -sS \
  "https://api.anthropic.com/v1/compliance/organizations/91012d09-e48b-438e-a489-1bebfd8fa6f9/roles" \
  -H "x-api-key: $ANTHROPIC_COMPLIANCE_ACCESS_KEY" \
  -H "anthropic-version: 2026-10-21"
```

The UUID in the path is the organization's `uuid`, so a company with several linked organizations makes the call once per organization. For the detail panel, Get Compliance Role returns a single role by its ID, such as `rbac_role_01N2pQrS8tUvWxYz5AbCdEfGh`, with no need to page through the whole list.

Both endpoints require a Compliance Access Key with the `read:compliance_org_data` scope. An Admin API key returns 403 Forbidden.